**Choosing between `data` and `sales_records`**

A prompt author wrapping sales figures for Claude might hesitate between a broad label like `data` and a narrow one like `sales_records`. Both are valid, yet the narrower label is usually the better pick, because more specific names generally outperform generic ones. These labels are the names of XML tags, the opening and closing angle-bracket markers that enclose content in a prompt and describe to Claude what that content is. Names such as `my_code` and `athlete_information` likewise state what their blocks hold.